**Q: How does Top users rank people in Claude for Government Analytics? We have 300 staff, and one of them transferred in from another organization last week.**

The **Top users** table lists the users with the most tokens in the time window you selected, and each person's figures combine their usage across all products. Up to 100 users are listed individually. Beyond that, a note tells you how many more are not listed, so you won't see all 300 there if they all have usage.

Your transferred colleague's earlier activity doesn't come along. Usage from before a person's move stays with the organization they left.